**Q: I assumed I could call the Zoom plugin's Android Contact Center skill myself, like any other user command. Is that right?**

No. In the partner-built Zoom plugin in anthropics/knowledge-work-plugins, the `contact-center/android` skill, which covers the Zoom Contact Center SDK for Android, is marked as not user-invocable. Its front matter lists seven trigger phrases:

```yaml
user-invocable: false
triggers:
  - "contact center android"
  - "zcc android"
  - "zoomccinterface android"
  - "zoomccchatservice"
  - "zoomccvideoservice"
  - "releasezoomccservice"
  - "android rejoin"
```

Some of these are plain topic phrases, such as "contact center android" and "android rejoin". Others are lowercase, identifier-style strings, such as "zoomccchatservice" and "releasezoomccservice". The plugin's explicit slash workflows, such as `/start` and `/debug-zoom`, are separate skills.